A developer at a logistics firm has been asked to prototype an assistant that can act on its own and call outside tools, and her company already builds on Microsoft's platform. She learns best by typing along, and slides about architecture rarely stick with her.

The Code with Claude session "Build AI agents using Claude in Microsoft Foundry" fits that need because it is a hands-on workshop. Participants follow three steps: they provision Claude in Microsoft Foundry, they connect it to a real MCP server with Claude Code, and they build a working agent. Anthropic's description of the session says attendees will "leave with running code and a cupcake to prove it." The session page on claude.com offers a recording to watch, so the developer can see how provisioning, the MCP connection and agent building are carried out.